A real estate photographer returns from a shoot with dim interior photos, and in one room a stray trash bin sits in the corner of the frame. Reshooting would cost a day. Editing what she already has is the better route, and fal Agent covers that kind of work. fal Agent is a creative agent powered by Claude and built on the fal generative media platform. fal's Claude Marketplace listing says it can edit and refine assets, transforming existing media "with relighting, camera control, object removal, style transfer, and more." Relighting addresses the dim rooms, and object removal addresses the bin. Camera control and style transfer, which applies a different visual style to a piece of media, are available for other jobs.